A technical writer has Claude Code compare her draft against a very long changelog page. The reply covers the first releases listed and then stops, with a note that part of the page wasn't read.

Length limits explain this. Claude Code reads pages in one of two ways. The built-in `web-fetch` subagent, a helper with its own context window that reads web pages for Claude, reads pages of up to about 48,000 characters in full. When Claude calls the WebFetch tool itself instead, WebFetch reads the first 100,000 characters.

Whenever Claude omits the end of a long page or reports an unread portion, she should ask it to fetch the next part of the page. That request needs Claude Code v2.1.290 or later, so on an older version she has to update before continuing through the changelog this way.